A successful Claude API response does not show that protected health information (PHI) was permitted in the request. When a HIPAA-enabled organization calls a feature lacking HIPAA eligibility, the call may go through or may fail with a `400` error. PHI has to stay out of that feature in both cases, because the feature is not part of the organization's HIPAA readiness arrangement.